A CTO replacing some manual code review with agents worries that she has traded one risk for another and lost her people from the process. Anthropic Deputy CISO Jason Clinton gave an enduring principle for the Test (CI, or continuous integration) stage in his July 21, 2026 article on Anthropic's AI-native software development lifecycle. Automated reviews are a different type of risk, and they are controlled differently: through multiple gates and through agents with separate context windows. Humans stay in the loop, but they may be at different places in the lifecycle depending on the nature of the codebase.

The article also says who responds when the pipeline fails at Anthropic: "When CI does break, Claude Tag acts as our first responder for CI/CD failures."